`usage.iterations` appears in every Claude Messages API response once the compaction beta (`compact-2026-01-12`) is enabled, whether or not anything was summarized. An entry of type `compaction` shows up only if a new compaction was triggered during that request. Sending back an earlier `compaction` block, the block holding a previous summary, adds no compaction cost, and the top-level usage fields stay accurate for such a request.